`@browser`, followed by a task, directs Claude to use Chrome from the Claude Code VS Code extension. This prompt has Claude check a local dev server for console errors:

```text
@browser go to localhost:3000 and check the console for errors
```

The address `localhost:3000` is only an example and should be replaced with the address of your own app. Type the prompt in the prompt box after checking the Claude in Chrome prerequisites.